**`finally` and `.env` in an MCP client**

A `finally` block is one way for a Model Context Protocol (MCP) client to make sure its server connection is always closed, and a `.env` file is where it should store API keys. The TypeScript "Build an MCP client" tutorial closes its connection this way:

```typescript
} finally {
  await mcpClient.cleanup();
  process.exit(0);
}
```

The connection should stay open for as long as the server is needed, and the client should handle server disconnections. Besides protecting keys, security calls for validating server responses and being cautious with tool permissions.